Before it opens the contract, the vendor-agreement-review skill in Anthropic's commercial-legal plugin tells Claude to read the practice profile at `~/.claude/plugins/config/claude-for-legal/commercial-legal/CLAUDE.md`. The playbook in that file is treated as the source of truth. It records the team's standard positions, which are the team's own and not the market standard, along with fallbacks it has accepted before, terms it never accepts, who approves what, and the one deal-breaker to check first.